`create` and `insert` are two commands of the Claude API's text editor tool (`text_editor_20250728`), both carried out by the application's code. `create` receives `path` and `file_text`, and it creates or overwrites the file with that text. If the file already exists, the application makes a backup. `insert` receives `path`, `insert_line` and `insert_text`, and it places the text after the given line. An `insert_line` of 0 means the beginning of the file.